An architecture diagram for a nonprofit's donor-newsletter assistant has one box labeled "Anthropic" that holds everything, including the outside services the assistant will call. Thandiwe, the developer, suspects the box is drawn wrong.

It is. Her app uses the Claude API, and it would reach those outside services through remote MCP servers, which give remote access to services and tools over the MCP protocol. The Anthropic MCP connector API is the means of connecting, but the servers have been deployed by several companies. The ones Anthropic lists as examples are third-party services that Anthropic does not own, operate or endorse.

Thandiwe redraws the diagram with a separate box per company. For each one she reviews the security practices and terms, connects only if she trusts the server, and uses that company's documentation and connection instructions along with the necessary authentication credentials.